While debugging a reporting script, a developer at a marketing agency notices that the request logs show the campaign label the script asked about. She would prefer that the label stay out of those log lines.

The cause is how filtering works in the Usage and Cost Analytics API's project tag reports (beta, header `analytics-usage-cost-2026-08-24`). A project tag is a key and value pair, and a tag filter carries both in the URL, so both can appear in request logs:

```
tags[claude_project][campaign][]=spring-launch
```

Grouping by the tag avoids sending the value. The report returns one row for each value, and the script uses the rows for `spring-launch`:

```
group_by[]=tags.claude_project[campaign]
```

Two conditions come with this change. The key, `campaign`, is still in the URL. The request must also fit the limits on grouping by project or project tag, which don't apply to requests that only filter.